**Cleaning dead weight out of an agent prompt for Claude Opus 4.8. If I delete the forced status-message rule, won't users be left in the dark on long jobs?**

That rule is a good candidate for removal. Scaffolding that forces interim status messages looks like this:

```text
After every 3 tool calls, summarize progress
```

Claude Opus 4.8 provides more regular, higher-quality updates to the user throughout long agentic traces, so try taking the line out and reviewing what the model reports without it.

Should the updates turn out to be poorly calibrated for your use case in length or content, describe explicitly in the prompt what they should look like and provide examples.